**New to the Claude API here. I keep seeing different Sonnet numbers in examples. How many Sonnets are current, and do the newer ones accept longer input?**

Four Claude Sonnet models are current. Each is named in code by an alias, meaning a short model ID:

| Model | Alias |
|---|---|
| Claude Sonnet 5.6 | `claude-sonnet-5-6` |
| Claude Sonnet 5.5 | `claude-sonnet-5-5` |
| Claude Sonnet 5 | `claude-sonnet-5` |
| Claude Sonnet 4.6 | `claude-sonnet-4-6` |

The newer versions don't have a larger window. All four are Active and share a 1M-token context window with 128K max output tokens, so Claude Sonnet 4.6 has the same size limits as Claude Sonnet 5.6.